**Requesting a feature that HIPAA readiness excludes**

When an organization with HIPAA readiness enabled includes an ineligible feature in a Claude API request, the API can refuse it and name the feature in the error text. For `code_execution`, the message reads "The requested features are not available for HIPAA-configured organizations: code_execution." There are two ways forward: drop the named features and send the request again, or move the work to a separate organization if it has no HIPAA readiness requirement. This refusal arrives as HTTP status 400 with the error type `invalid_request_error`.